**"Review your agents' sessions for security issues with Claude" (Claude Cookbook, October 2026)**

"Review your agents' sessions for security issues with Claude" is a Claude Cookbook recipe that builds a review system for finished agent sessions. It accepts three kinds of input: Claude Managed Agents sessions, Messages API logs and Agent SDK logs. The system converts them into transcripts, uses code to flag what looks off, and then has Claude review each session inside a Managed Agents dynamic workflow. Its output is a ranked report with quoted evidence.